**I use `--allow-dangerously-skip-permissions` because it only makes bypass mode available. Plan mode is still totally hands-off until I approve the plan, right?**

No, and this is the main caution with that Claude Code flag. You're right about what it does: `--allow-dangerously-skip-permissions` adds `bypassPermissions` to the `Shift+Tab` mode cycle without starting the session in that mode.

```bash
claude --permission-mode default --allow-dangerously-skip-permissions
```

Plan mode changes, though. As long as `bypassPermissions` is in the cycle of an interactive terminal session, most edits and commands that Claude attempts in plan mode can run with no prompt, before you have approved any plan. If you depend on plan mode to hold back changes until you sign off, leave this flag out.